One script has to issue server certificates on several machines at a community radio station, some with OpenSSL 3 and some with 1.1.1. The draft uses `-copy_extensions`, which exists only in OpenSSL 3.0 and later. The aim is to give Claude access to a playlist MCP server.

The manual Docker Compose flow for MCP tunnels on Claude Platform (research preview) signs with `-extfile` instead, which also works on OpenSSL 1.1.x. With the CA in `data/`, `TUNNEL_DOMAIN` exported, and the extensions written to `data/tls.ext`, run:

```bash
openssl req -newkey rsa:2048 -nodes \
  -keyout data/tls.key -out /tmp/server.csr \
  -subj "/CN=${TUNNEL_DOMAIN}"
openssl x509 -req -in /tmp/server.csr \
  -CA data/ca.crt -CAkey data/ca.key -CAcreateserial \
  -out data/tls.crt -days 90 \
  -extfile data/tls.ext
```

The first command makes an RSA 2048 key and a certificate signing request (CSR). The second signs it, giving `data/tls.crt` a 90-day validity.